Someone judging whether a generated plot is right needs the plot, and someone reviewing a computer-use run needs its screenshots. The same goes for input images, PDFs, HTML, SVG and any file the model wrote. A hill-climbing eval of a Claude app is set up so that reviewers see these directly, either in the full viewer's Transcripts tab or by opening the referenced path. The claude-api skill lists this requirement as "Make artifacts visible".